**The `content` and `structured_content` arguments of `CallToolResult`**

`CallToolResult(content=..., structured_content=...)` carries one tool result in two forms in the Python SDK for the Model Context Protocol (MCP), version 2.4.0 or higher. `content` is a list holding a `TextContent` item with `type="text"`, meant for the language model to read. `structured_content` holds the same data as JSON matching the tool's output schema, produced by calling `model_dump(mode="json")` on a Pydantic object. In this example from the weather server tutorial, `alerts` is an `Alerts` instance and `text` is a string.

```python
from mcp.types import CallToolResult, TextContent

return CallToolResult(
    content=[TextContent(type="text", text=text)],
    structured_content=alerts.model_dump(mode="json"),
)
```